**I want to change my plan and pick up some usage credits while I'm at it. I figured I'd pay right inside Claude Duet for Mac, like with other apps. Can I?**

No, the purchase doesn't happen in the app. Both plans and usage credits are bought on the web. You don't have to find the site yourself, though, because Claude Duet for Mac opens claude.ai for you, and you buy there. Since the Mac app uses the same account as Claude Duet on the web and on your phone, make the purchase while signed in to that account.